Once Zoom redirects a user back with an auth code, an app acting on that user's behalf still needs an access token before it can call APIs. It gets one by posting `grant_type=authorization_code`, the code and the redirect URI, with its client credentials base64-encoded in a Basic header:

```bash
curl -X POST "https://zoom.us/oauth/token" \
  -H "Authorization: Basic {base64(clientId:clientSecret)}" \
  -d "grant_type=authorization_code&code={authCode}&redirect_uri={redirectUri}"
```

That request is the OAuth 2.0 token exchange in the authentication reference of the partner-built Zoom plugin from Anthropic's knowledge-work-plugins repository.